**Timeline of a first link: from `request_uri` to the first billed request**

This walk-through follows one customer through linked billing, part of Claude Platform OAuth (beta), in which an app bills Claude API requests to a customer's Claude organization.

**09:00.** The app creates a pushed authorization request and sends the customer to approve. She gets pulled into a meeting.

**09:14.** She opens the approval page and sees an error, because a `request_uri` expires 10 minutes after creation. The page doesn't return her browser to the app, so no callback arrives. A closed approval page or a reused `request_uri` (each works once) would be equally silent, and the app can't distinguish the three. It creates a new pushed authorization request.

**09:16.** She approves, but the code exchange fails with `unauthorized_client` and the description `the client is not registered for this grant`. The app has no operator service account, so the developer chooses one in the Claude Console. Had the description named a workspace problem, the fix would be an unarchived default workspace that the account is a member of, such as the built-in **Default**.

**09:18.** The developer exchanges the same code, since this refusal doesn't use it up. It fails again, because saved changes can take a few minutes to reach `auth.claude.com`.

**09:20.** Another retry succeeds inside the code's 5-minute life. After expiry, she would have had to approve again.

**09:20, two seconds later.** The first billed request gets 403 `user_profile_billing_not_authorized` although the connection status reads `connected`. New connections usually work at once but can need about 10 seconds after the exchange. The app waits out that time and sends the request once more. If a correct request were still refused, and it wasn't using an earlier connection's access token, its request ID would go to Anthropic support or the Anthropic account team.